A team planning to route Claude API calls to its private Model Context Protocol (MCP) servers should weigh what is guaranteed. Cloudflare, the third-party provider behind the transport, commits to no availability, and the feature itself is offered "as-is", with nothing promised about uptime, support or continuity. Anthropic can change it or end it whenever it chooses. Those conditions apply because MCP tunnels on Claude Platform are a research preview, and access starts with the request form at claude.com/form/mcp-tunnels.